**`httpx` next to `httpx2` in mixed-use modules**

`httpx` can remain in a module upgraded to the `anthropic` Python SDK 1.x when that module also talks to other services with it. The module then imports `httpx2`, the SDK's HTTP library, as a second import, and only the objects bound for the SDK switch over.

```python
import httpx    # other services
import httpx2   # objects for the SDK
from anthropic import Anthropic

other = httpx.Client()
client = Anthropic(timeout=httpx2.Timeout(60.0, connect=5.0))
```

`httpx` keeps its place in the declared dependencies for as long as some non-SDK code needs it, and no longer.